**Why doesn't Claude remember my last request?**

*I sent a follow-up question through the Claude API, and it's as if the first exchange never happened. Am I missing a setting?*

By default, the Claude Messages API is stateless, so every request has to carry the whole conversation history in `messages`. A request that holds only your follow-up gives Claude nothing from the earlier exchange.

To go on with a conversation, keep the earlier messages and append two more:

1. An `assistant` message that contains the `content` array from the last response, unmodified.
2. A `user` message with the next turn.

During tool use, that array can include `thinking` and `tool_use` blocks. Those blocks must be returned exactly as you received them, so pass the full array back and not just the text that you pulled out of it.